The `Update` method on `client.Beta.Sessions.Resources`, in the Anthropic Go SDK's beta namespace, changes the token of a GitHub repository that is already mounted in a Claude Managed Agents session. It acts on the existing session resource, named by its resource ID. The params struct supplies the session ID and the new token, which is written as a plain string with no `anthropic.String` wrapper.

```go
_, err = client.Beta.Sessions.Resources.Update(ctx, repoResourceID, anthropic.BetaSessionResourceUpdateParams{
    SessionID:          session.ID,
    AuthorizationToken: "ghp_your_new_github_token",
})
if err != nil {
    panic(err)
}
```